**FedRAMP High, IL2 and IL5 compared: Claude on Vertex AI as of April 2, 2025**

Anthropic's announcement of April 2, 2025 about Claude on Google Cloud's Vertex AI named three levels. Two were authorized and one was a future prospect. FedRAMP stands for the Federal Risk and Authorization Management Program, which gives federal cloud services a standardized approach to security assessment. IL2 is Department of Defense (DoD) Impact Level 2, and IL5 relates to more sensitive DoD workloads.

| Level | Status on April 2, 2025 | Users or workloads named | Data or fields named |
|---|---|---|---|
| FedRAMP High | Authorized | Federal agencies | Sensitive unclassified data; healthcare, law enforcement, finance, and emergency services |
| IL2 | Authorized | Defense contractors and agencies | Non-controlled unclassified information |
| IL5 | Future compatibility | More sensitive Department of Defense workloads | None named |

Both authorized levels were stated as upper bounds. According to Anthropic, federal agencies can use Claude in environments authorized up to FedRAMP High while maintaining compliance requirements for sensitive unclassified data. Defense contractors and agencies can use it in environments authorized up to IL2, on the condition that the information they are working with is non-controlled and unclassified.

IL5 was not among the authorizations announced. Anthropic said that FedRAMP High and IL2 availability laid groundwork toward future IL5 compatibility, which would enable use with more sensitive Department of Defense workloads.